# Practice problems: effort and re-runs on Claude Opus 5.5

These problems use Anthropic's measurements of Claude Opus 5.5 on a subset of the SWE-bench Pro coding benchmark. Effort is the setting that exchanges cost for intelligence, and this model defaults to `medium`.

**1. Index the per-task cost at `high` to 100. Fill in the other levels.**

*Answer:* `low` is about 33 and scores about 8 points below `high`. `medium` is about 70 and scores about 2.5 points below. `xhigh` is 250 and scores about 1.4 points above. Anthropic computed the ratios from unrounded costs, so dividing rounded dollar amounts may give slightly different values.

**2. Which of those levels has the least replication?**

*Answer:* `xhigh`, which has a single run. The other three levels each average two. All ran September 19 to 20, 2026, under a 16,384-token cap per turn, the same one used for Claude Opus 5 in August 2026. The cap cut off 2 attempts, both at `xhigh`.

**3. Escalation means re-running only failed tasks. Order the four measured policies by cost.**

*Answer:*

1. `low`, with failures retried at `high`: about $0.17 USD, 96.4% to 97.5% solved across run pairings.
2. `medium`, with failures retried at `high`: about $0.24 USD, 96.0% to 97.1%.
3. One pass at `high`: $0.29 USD, 94.8% to 95.8%.
4. `high`, retried on its own failures: $0.31 USD, 96.9%.

**4. A classmate sets 97.5% next to a public leaderboard entry. What is wrong?**

*Answer:* Scores on Anthropic's subset are not comparable to the public SWE-bench Pro leaderboard. They are also not comparable to the SWE-bench Pro results in the Claude Opus 5.5 system card, which used `max` effort and another problem set.